**Q: Is there a supported way to keep the full model conversations in git alongside my eval? I built it with `/claude-api build-eval`, and the default seems to drop them.**

Yes. The option is called "Commit the eval and transcripts". It contains everything in the recommended commit (runner, inputs, grader and `.claude/hillclimb/<flow>/`) and adds the `traces/` directory, where the transcripts are stored.

Choose it only when the transcripts themselves are evidence you want in the repository, for example a record of what the app said on each case at baseline. If your aim is just to rerun the eval later, the recommended commit without `traces/` does that job. The workflow quotes a file count and size for both options, so check what the transcripts add before picking.